Claude for Government gives department-level administrators the ability to allocate seats and prepaid usage to sub-agencies. Each sub-agency can still be allowed to manage its own users. Anthropic described this capability in its July 7, 2026 announcement as part of administration that matches how departments are organized.